A product team's analyst has an agent that writes competitive landscape briefs. Before trusting it with real money, she wants a trial run that stops after about ten cents, and she wants to confirm that the limit took hold.

In Claude Managed Agents, the `budget` field on `sessions.create` sets an enforced spend cap for one session. With the Python SDK (`anthropic>=0.121.0`), where `analyst` and `env` are her existing agent and environment:

```python
import anthropic

client = anthropic.Anthropic()
session = client.beta.sessions.create(
    agent=analyst.id,
    environment_id=env.id,
    budget={
        "type": "limit",
        "max_list_cost": {"currency": "USD", "amount": "10"},
    },
    initial_events=[
        {
            "type": "user.message",
            "content": [{"type": "text", "text": "Write a competitive landscape brief."}],
        }
    ],
    betas=["managed-agents-2026-04-01"],
)
print(session.budget.max_list_cost.amount)
```

The amount is in minor units, so "10" means ten cents. The configured cap reads back from `session.budget.max_list_cost`. The budget must be attached at creation and cannot be added to an uncapped session later.